**Why the old CA outlives the deployment of the new one**

Suppose a team runs a Claude Enterprise MCP tunnel on three Docker Compose hosts and has moved only two of them to a new certificate authority (CA). Revoking the old CA at that point would break requests on the third host straight away. Service there would return only after an Owner re-added the old CA or the team finished replacing it. The replacement procedures avoid this by placing the step "Revoke the old CA" after a successful tool-call test of the tunnel.